The Sequence connector lets Claude review invoices in a user's Sequence billing data. Its Claude marketplace listing names this feature "Track invoices" and gives its purpose as finding outstanding and overdue revenue. Among the connector's invoice tools are `getInvoice`, `listInvoices` and `getOutstandingInvoices`.